**Two colleagues read Claude responses differently in C#: one uses `TryPick…`, the other `.Value`. Is one of them doing it wrong?**

Both are correct. In the Anthropic C# SDK, each item in `response.Content` is a `ContentBlock`, a union wrapper that holds one of several block types, and there are two ways to reach the type inside. The `TryPick*` methods narrow the union one block at a time. With LINQ, `.Select(b => b.Value)` unwraps each block to its variant object and `.OfType<T>()` filters by type.

```csharp
// TryPick*
foreach (var block in response.Content)
{
    if (block.TryPickText(out TextBlock? text))
        Console.WriteLine(text.Text);
}

// LINQ
var texts = response.Content.Select(b => b.Value).OfType<TextBlock>();
var thoughts = response.Content.Select(b => b.Value).OfType<ThinkingBlock>();
```

The LINQ form needs `System.Linq`, so add that `using` if your project doesn't enable `ImplicitUsings`.